**Listing the same workers twice, on purpose**

A team that relied on the `coordinator` type to confine work to chosen agents has to restate that limit in two places on `multiagent_20261001` in Claude Managed Agents (beta). Direct delegation is confined by `subagents.inline_agents: {"type": "disabled"}`. Workflow runs, the background multi-agent jobs, do not use the roster, so when they are on the chosen agents must appear again in `workflows.predefined_agents`, alongside:

```python
"workflows": {"type": "enabled",
              "predefined_agents": [reviewer.id, test_writer.id],
              "inline_agents": {"type": "disabled"}}
```

Without the second `inline_agents` setting, a workflow can define agents of its own.